**Q: Writing a utility that stamps `cache_control` onto a chosen block of a Claude request. Any block types it should refuse?**

A: Three. Most blocks work with Claude prompt caching, but these are exceptions:

1. **Thinking blocks.** They can't be cached directly with `cache_control`. They can still be cached alongside other content when they appear in previous assistant turns.
2. **Sub-content blocks**, meaning blocks nested inside a top-level content block, such as citations. They can't be cached directly either, so have the utility mark the enclosing top-level block instead.
3. **Empty text blocks.** These can't be cached at all.

Tool definitions, system content blocks, non-empty text, tool use and tool result blocks, and images and documents in user turns are all valid targets.